**Q: Prettier after every edit in Claude Code. How?**

Use a hook, a shell command that Claude Code runs automatically, on the `PostToolUse` event with the matcher `Edit|Write`. Add this to a settings file such as `~/.claude/settings.json`:

```json
{
  "hooks": {
    "PostToolUse": [
      {
        "matcher": "Edit|Write",
        "hooks": [{ "type": "command", "command": "f=$(jq -r '.tool_input.file_path') && npx prettier --write --ignore-unknown \"$f\"" }]
      }
    ]
  }
}
```

The command uses `jq -r '.tool_input.file_path'` to get the edited file's path, stores it in `f`, and passes it to `npx prettier --write --ignore-unknown`. If your settings already contain a `hooks` object, add `PostToolUse` as a key inside it instead of replacing the object.